A data engineer named Tomás left a Claude Code session working in the background on a schema migration. He wants to glance at what it has printed lately, and he would rather not attach his terminal to the session just to read a few lines.

The Claude Code command `claude logs <id|name>` does exactly that: it prints recent output from a background session. With the session's ID, he runs:

```bash
claude logs 7c5dcf5d
```

If Tomás remembers what the session is called but not its ID, he can pass part of the session's name in the same position. That shortcut depends on the version: matching by partial name needs Claude Code v2.1.290 or later, so on an older install he has to supply the ID.